`from anthropic import AnthropicVertex` brings in the Python client for Claude Models on Google Cloud (Google managed). Its constructor takes `project_id` and `region`, where `"global"` selects the global endpoint, and it authenticates with Application Default Credentials. Messages go out through `client.messages.create`:

```python
from anthropic import AnthropicVertex

client = AnthropicVertex(project_id="MY_PROJECT_ID", region="global")

message = client.messages.create(
    model="claude-opus-5-6",
    max_tokens=1024,
    messages=[{"role": "user", "content": "Hey Claude!"}],
)
print(message)
```

Since the example calls Claude Opus 5.6, the project needs data sharing turned on or zero data retention approved for that model; otherwise the request returns a 403 error.